**Q: We invited Claude to our private #launch-planning channel last week. Why can't I ask about it from my DM?**

Claude Tag (Claude in Slack) can read a private channel only from inside that channel. The invite lets Claude work in #launch-planning, but it doesn't let Claude read those messages from anywhere else, whether that is another channel or your DM.

So post the question in #launch-planning itself and tag Claude there. Public channels behave differently, which may be where the expectation came from: you can name a public channel in a DM and get an answer, because Claude's Slack search covers the workspace's public channels. A private channel has no such route, and questions about it must be asked within it.